A developer who needs Claude's answer to match a particular JSON shape describes the shape as a JSON schema and sends it along with the Claude API request. Claude's response then conforms to what was sent. The name of this Claude Platform feature is structured outputs, and the schema that governs the response is always one that the developer provides in the request.